`PreToolUse` is a Claude Code hook event, and paired with the matcher `Bash` it runs a handler before each Bash tool call. The settings.json below attaches a handler of type `"command"` that runs the script at `~/.claude/hooks/check-bash.sh`. The block goes under the `hooks` key, which any Claude Code settings file accepts.

```json
{
  "hooks": {
    "PreToolUse": [
      {
        "matcher": "Bash",
        "hooks": [
          { "type": "command", "command": "~/.claude/hooks/check-bash.sh" }
        ]
      }
    ]
  }
}
```